**The `&hardening` anchor in the MCP tunnel Compose file**

`&hardening` is the YAML anchor that the reference `docker-compose.yaml` for a Claude Enterprise MCP tunnel attaches to its shared container settings. Each of the three services, `setup`, `mcp-proxy` and `tunnel-client`, merges the block in with `<<: *hardening`.

```yaml
x-hardening: &hardening
  user: "65532:65532"
  read_only: true
  security_opt:
    - no-new-privileges:true
  cap_drop:
    - ALL
  logging:
    options:
      max-size: "10m"
      max-file: "3"
```

The block sets the user and group to 65532, marks the container read-only, turns on `no-new-privileges`, drops all capabilities, and sets two log options.